Enum parameters such as `model` and `service_tier` have a "relaxed" type in the Anthropic Ruby SDK, meaning each accepts an enum constant or the constant's literal value. The difference lies in typing: the SDK's constants are tagged symbols, and passing them preserves that tagged type information. The literals `:"claude-opus-5-6"` and `:auto` are permitted equivalents of the constants shown here.

```ruby
anthropic = Anthropic::Client.new
anthropic.messages.create(
  max_tokens: 1024,
  messages: [{role: "user", content: "Hello, Claude"}],
  model: Anthropic::Model::CLAUDE_OPUS_5_6,
  service_tier: Anthropic::MessageCreateParams::ServiceTier::AUTO
)
```